**Q: First Zoom Meeting SDK project here. My understanding is that the signature has to be created on a server, not in the page's JavaScript. Is that correct?**

Yes, that is correct according to the Meeting SDK preflight runbook in the partner-built Zoom plugin, part of Anthropic's knowledge-work-plugins repository. The runbook says to generate the signature server-side using the SDK Secret, and it warns never to expose the SDK Secret in browser code.

In practice the secret stays on the backend, and the frontend obtains the signature from a signature endpoint before it makes the join call. The same runbook treats that endpoint as a required piece of a minimal Meeting SDK build, alongside a frontend join through `ZoomMtg` or `ZoomMtgEmbedded`.